Priya, a finance analyst, built a dashboard of quarterly revenue from her company's Snowflake warehouse and shared it with a regional manager. The manager asked whether he needs his own way into the warehouse or whether he is looking at numbers pulled through Priya's account.

The dashboard came from Claude Data, the Claude feature that writes queries against connected sources and turns the results into charts. Priya hasn't turned on live sharing, a beta option. In that case, a shared dashboard fetches its data with each viewer's own connections, so the manager's view runs on his connection to Snowflake, not hers.

If she wants colleagues to see results from her connection, live sharing does that. It also shows those results to everyone she shares with, including people who lack access to the source, so she should review the contents first.